The scheduling document of Anthropic's Claude for Manufacturing plugin counts a person as a legitimate trigger for the morning report, alongside automated schedulers. It says that saying "morning report" at 6:15am produces the same artifact. By its account, this costs the supervisor two minutes rather than the ninety typically spent assembling the report by hand, and it is where most plants will start.